**Managed settings in Claude Code**

Managed settings are the values an organization deploys, and they occupy the top precedence level in Claude Code. If they set `spinnerTipsEnabled`, the key for tips under the spinner, to `true`, that value overrides user, project, and local settings as well as the `--settings` flag. Turning the tips off then requires asking your administrator to change the managed value. Run `/status` inside Claude Code to see which managed source applies.